**Q: Oops, I put something wrong in last week's entry in our case's `log.md` in the legal-clinic plugin. Should I go back and fix that entry?**

Leave it as it is and add a new entry that references the old one. The client communication log in Anthropic's Claude for Law School Clinics plugin (`legal-clinic`, in anthropics/claude-for-legal) is append-only, and past entries are never edited. The same approach applies whether an entry was wrong or simply needs clarification. The `client-comms/` README explains why: the record of what was said and when is part of the client file, and "rewriting history defeats the purpose." Your new entry carries the correction, and the original stays in the log unchanged.